The Productivity plugin is an optional part of week-ahead meeting prep in Claude Cowork. It supplies `/start` and other personal-planning skills as a starting point, but the workflow doesn't depend on it. If an admin manages plugins and Productivity isn't available yet, the plugin step can be skipped, and the week-ahead prompt asking Claude for context and agendas per meeting still works.